**Interleaved thinking in a Claude tool loop**

Anthropic's Claude Platform tutorial "Build an agent that thinks across tool calls" builds a small inventory agent. It answers questions about a shop's stock using a single tool, `get_record`, reasons between its lookups, and carries that reasoning from one turn into the next. To follow it you need the SDK for your language and a credential for the Claude API. Its requests use `claude-opus-5-6` with adaptive thinking.

One question can need several lookups. Asked whether product MUG-7 will sell out before a reorder lands, the agent has to read the product record and then the supplier record. When Claude needs a tool, the Messages API response ends with the tool call and contains no answer. An application that sends only one request therefore stops at the first call. It needs a loop that executes each call and sends back the result.

In the tutorial's illustrated run, the loop makes three requests: the first yields the MUG-7 lookup, the second yields the SUP-2 lookup, and the third yields the answer. Those three requests together make up one assistant turn. Claude thinks again after each tool result inside that turn, and this pattern is named interleaved thinking.

The reasoning has to travel with the conversation. Before adding a tool result, the application appends Claude's entire response to its message list, as in this Python SDK line:

```python
messages.append({"role": "assistant", "content": response.content})
```

Passing `response.content` whole returns the thinking blocks, the content blocks that hold Claude's reasoning, exactly as they arrived.